**Pre-Release Checklist: Upgrading a Service to Claude Haiku 5.5**

Claude Haiku 4.5, the previous Haiku generation, is still served, so a service can stay on it while this list is completed. It offers a 200K context window and 64K max output, has no `effort` parameter, and uses manual extended thinking, configured with `budget_tokens`. Tick each item before sending Claude API traffic to Claude Haiku 5.5.

- [ ] **No `budget_tokens` remains.** This field is valid on Claude Haiku 4.5, and Claude Haiku 5.5 answers it with a 400.
- [ ] **No assistant prefill remains.** A prefill is text placed at the start of the assistant's turn for the model to continue. Claude Haiku 5.5 returns a 400 for it.
- [ ] **Sampling parameters are removed.** Non-default values produce a 400 on Claude Haiku 5.5. If the service sends API version `2026-10-21`, every value is rejected, including one that matches the default.
- [ ] **Computer use points at the right toolset.** On the Claude API and Google Cloud, Claude Haiku 5.5 needs `computer_toolset_20260801`.
- [ ] **History-rewriting code has been found.** Claude Haiku 5.5 uses preserved thinking: thinking blocks from earlier responses that are replayed in later requests become invalid once an earlier turn is edited. Review any code that changes past messages before resending them.
- [ ] **Token figures are measured again.** The tokenizer in Claude Haiku 5.5 is newer and turns identical text into about 30% more tokens. Size limits, alerts and forecasts based on older counts will read too low.

The first five items are breaking changes for code written for Claude Haiku 4.5. The last one changes the numbers a service tracks.